**Output tokens are written in sequence**

Output tokens are the tokens Claude generates in a Claude API response, and the model writes them one at a time. Each token therefore adds to the time to finish, and each token that Claude doesn't have to write comes off it. The count covers more than the reply text that a user reads. Thinking tokens, which the model produces while reasoning, are part of the output too, so a cut in thinking shortens the wait in the same way as a cut in visible text.